The `audit.md` checklist in the eval-audit-and-sweep skill, from Anthropic's "Picking the Right Model" workshop in the anthropics/cwc-workshops repository, opens its metrics hygiene checks by saying that pass rate alone rarely answers the user's actual question. That question is usually some form of "what is the best quality I can get for a given cost or latency?" Claude is told to verify that each per-trial metric reflects the model under test rather than the test rig, and that the eval's report shows pass rate, cost per success and latency side by side for each arm, meaning each configuration being compared.